Average gap versus TTL is the weakest of three shortcuts for estimating Claude API prompt cache hit rate without usage data. It checks whether the mean spacing of requests is shorter than the cache's time to live, and in doing so ignores burstiness. Either alternative beats it: a TTL walk over sorted request timestamps, or, when only aggregate volume is known, the Poisson approximation `1 - e^(-lambda·TTL)` with lambda in requests per second.